**What a GREEN result means for an NDA**

"Route to signature" is the meaning of GREEN when a non-disclosure agreement (NDA) is triaged. The rating is designed so that people who are not lawyers, such as sales or business development staff, can run the check themselves before pinging legal. Negotiating is outside what the check does. This self-serve NDA triage is part of the Commercial Counsel plugin, found under `commercial-legal` in Anthropic's claude-for-legal GitHub repository.